**Limited** and **Trusted** are the two alternatives to **Specific Google data** under **Access to Google data** when an administrator allows the Claude Console for Claude Models on Google Cloud (Anthropic managed) in the Google Admin console. **Limited** lets the app access only unrestricted Google services; choose it if your organization doesn't restrict any. **Trusted** opens all Google services, restricted and unrestricted. Use it only if neither other option is possible, since it doesn't limit the app to the scopes the Claude Console requests.